Kofi, a data analyst, reviews a dashboard in his browser, spots something to change, then switches to his terminal to describe it, dozens of times a day. The dashboard is an artifact, a live page that his Claude Code session published to claude.ai, so he can stay on the page instead. In Claude Code v2.1.228 or later, after a session publishes an artifact, Claude Code watches that artifact for comments. When Kofi sends Claude a comment, by selecting **Send to Claude** or mentioning `@claude`, it reaches his session right away, and Claude can read the thread and reply without being asked.

The session's permission mode decides whether Claude replies on its own, waits for his approval, or pauses, as it does in plan mode. Before v2.1.326, watching comments also needs feature-flag fetching turned on.